**Telling apart failures when creating an organization invite**

An HTTP status alone does not identify why an invitation failed, because the endpoint-specific errors of `POST /v1/organizations/invites` in the Claude API share status 400, with `sandbox_egress_restricted` as the single one that uses 403. The general HTTP errors can occur on this endpoint too. To see which specific condition applied, for example `email_domain_not_allowed` or `org_member_limit_exceeded`, a client reads the value at `error.details.error_code` in the response body.